**Q: As an admin, which of Claude Design and its sibling tools are already switched on for an organization, and which come later?**

Anthropic's Claude Design product page says Claude Design, Claude Slides, Claude Docs, and Claude Data are on by default today. Claude Sheets, Claude Whiteboards, and Claude Motion will be on by default starting January 6, 2027. Admins can turn those three on sooner or keep them off.

Some organizations are exceptions: those that are HIPAA-enabled, have organization-wide zero data retention (ZDR), or use customer-managed encryption keys (CMEK). Nothing turns on by default there, and some types aren't available. Claude Whiteboards also isn't available to organizations with K-12 terms or a hybrid deployment.